When extraction with Claude on Amazon Bedrock is a critical production task, when the data has complex nesting, or when accuracy must be as high as possible, the generic `to_json` tool is not the recommended option. That tool accepts any object and leaves the field definitions to the prompt, which saves setup at some cost in quality. For those three situations, the Claude Academy course "Claude with Amazon Bedrock" says to stick with a dedicated JSON schema.